Self-hosted Managed Agents under legacy zero data retention (Legacy ZDR) is the single exception to the rule that Claude Managed Agents is not ZDR eligible. The product spans `/v1/agents`, `/v1/sessions` and `/v1/environments`, and none of it is HIPAA eligible; these ratings apply to every Managed Agents sub-feature. Sessions are stateful resources, and their transcripts persist until you delete them. Under Enterprise Frontier Safeguards (EFS ZDR, in beta) or with Anthropic Human Review off, Anthropic's Managed Agents service runs sessions only in some workspaces.